The migration path in SEP-2164, the Model Context Protocol (MCP) proposal created on 2026-01-28, opens with a step for SDK maintainers: MCP SDKs should update the error code they return for a resource that is not found to `-32602`, the JSON-RPC Invalid Params code. When the proposal was written, the TypeScript SDK already used that value, while the C#, Rust, Java, Go and PHP SDKs returned `-32002`, Kotlin returned `-32603` and Python returned `0`.